# Decision guide: what tracing data should Anthropic SDK requests carry?

The Anthropic SDK writes tracing headers through the OpenTelemetry propagator that your application registers. Trace context (headers such as `traceparent`) identifies the trace. Baggage is a set of key-value pairs in the W3C `baggage` header. Pick the case that matches your goal.

**You want trace context and nothing more.** Register the W3C trace context propagator alone. Baggage is sent only when the propagator writes it. Registering this propagator is also the fix when requests show no `traceparent` header.

**You want `user.id` on Claude API spans.** Send a `user.id` baggage entry and register the W3C baggage propagator, a step that C# can skip. TypeScript applications also register a context manager. Keep email addresses out of the ID. The attribute is not set for organizations that have a HIPAA or FERPA data-handling restriction with Anthropic.

**Your HTTP client instrumentation already sends these headers.** Turn off the SDK's propagation, an option in every SDK except C#. In Python:

```python
from anthropic import Anthropic

client = Anthropic(open_telemetry={"propagation": False})
```

The SDK continues to emit spans.

**You want an MCP server's spans in your trace.** During an MCP tool call, the current span is the SDK's tool span, and a server that reads trace context from `_meta` can attach its spans below it. Whether the context reaches the server depends on the MCP client library:

| MCP client library | Sends context in `_meta` on its own |
| --- | --- |
| Python `mcp`, from version 2.0 | Yes |
| C# `ModelContextProtocol` | Yes |
| TypeScript, Go, Java, Ruby, PHP MCP SDKs | No |